**Reference card: refusals from the status check and the unlink endpoint, by cause**

Two Claude API calls manage customers under Linked billing in Claude Platform OAuth (a Beta Service, so behavior can change):

- The **status check**, `GET /v1/user_profiles/{id}`, tells you whether a customer's user profile is linked.
- The **unlink endpoint**, `POST /v1/user_profiles/{id}/unlink`, ends every connection of your app on that profile.

Both are called as the app's operator service account, with an access token from Workload Identity Federation. The `oauth_app_id` value is the app's client ID, such as `clid_01ABcDeFgHiJkLmNoPqRsTuV`.

Start from the mistake and read across to the status code it produces.

| What went wrong | Status check | Unlink |
| --- | --- | --- |
| No beta header | `400` | `404` |
| `oauth_app_id` not in client ID form | `400` | `400` |
| No credential, or an invalid one | `401` | `401` |
| Federation rule lacks `workspace:developer` | `401` | `401` |
| Caller isn't the operator service account of the app in `oauth_app_id` | `403` | `403` |
| That account's token is limited to one session | `403` | `403` |
| No such user profile | `404` | `404` |

The unlink endpoint also answers `400` when `oauth_app_id` is left out.

Only the first row of the table differs between the calls. Before concluding from an unlink `404` that a profile is gone, confirm that the request carried `anthropic-beta: user-profiles-search-2026-08-30`.

A scope problem on the federation rule surfaces as `401`, not `403`. The `403` cases concern which account is calling and whether its token is limited to one session.